**Three kinds of work at Capitec, before and with Claude**

The Claude customer case study on Capitec, one of South Africa's largest banks by client volume, describes changes in how calls are answered, how ideas reach engineers and how code is reviewed.

| Work | Before | With Claude |
|---|---|---|
| Client calls | Callers were asked questions to establish the reason for the call. | Capitec Pulse works out the likely reason before the call connects. |
| Passing on an idea | A head of marketing described it in a meeting, and engineers built something never quite right. | Marketing arrives with a prototype built in five hours with Claude. |

**Calls.** A client dials from within the Capitec app while logged in, using a voice service built on Amazon Connect. Agents built mainly on Claude Haiku and Claude Sonnet and running on Amazon Bedrock use the seven seconds of menu navigation to piece together what has probably gone wrong, and the person answering starts from there. The case study reports about 30% less call-center handling time and a rise of roughly 35% in client satisfaction.

**Ideas.** "Half the problem of an organization is context transfer," said Group CIO Andrew Baker. HR showed him its idea for performance insights as a working heat map rather than a requirements document. "We now lead with AI-driven prototypes instead of complex business requirements documents," he said.

**Code review.** Claude now comes first in the review order. It screens every code commit before a senior engineer sees it and sends back at least half for missing the quality bar.